**Troubleshooting: `tasks/get` says `input_required` but contains no questions**

*Applies to:* MCP clients implementing the persistent (Tasks) workflow as designed in SEP-2322, Multi Round-Trip Requests. That Model Context Protocol proposal was created on 2026-02-03 and has Final status; the current specification is authoritative where they differ.

**Symptom.** A client calls `tasks/get`, sees the state `input_required`, and looks in the same response for the server's input requests (for example, an elicitation asking for more information). It finds none.

**Cause.** This is the intended behavior. SEP-2322 left input requests out of the `tasks/get` response.

**Fix.** On seeing `input_required`, call `tasks/result`. Its response carries the `inputRequests` field. The client can then send its answers with `tasks/input_response`, or cancel the task if it chooses not to answer.

**Why the extra call exists.** Some implementations store task state on one piece of infrastructure and run the actual tool on another. Keeping the two calls apart lets `tasks/get` respond with a consistent latency profile no matter what state the task has reached. The authors knew this meant an additional round-trip and left it as something to optimize if it proved troublesome.

**Related mistake: parsing `inputRequests` as one object.** The field is a map, with each request under its own key:

```json
"inputRequests": {
  "github_login": {
    "method": "elicitation/create",
    "params": {
      "mode": "form",
      "message": "Please provide your GitHub username",
      "requestedSchema": {
        "type": "object",
        "properties": { "name": { "type": "string" } },
        "required": ["name"]
      }
    }
  }
}
```

The authors preferred this to a single object differentiated by something like the elicitation ID. Map keys are structurally unique, which spares SDKs and applications from writing conflict checks.